At a logistics firm, a developer named Lin added some readable paths and allowed domains to her own sandbox configuration in Claude Code, and they seem to have no effect. The IT administrator, for his part, has made the organization's managed settings file a link to a file kept in another folder.

Claude Code 2.1.290 added a warning for each case. When managed settings ignore user-configured sandbox allowRead paths or allowed domains, a warning now appears in /status and in doctor. Lin can run /status to see whether managed settings are the reason her entries are ignored.

The other warning concerns the administrator's arrangement: Claude Code warns when a managed settings file is a link to a file outside the managed settings folder.